**Q: I'd like to stop after Step 4 of the clinical-trial-protocol skill and assemble the final document another day. I believe that's allowed?**

That is correct. In the clinical-trial-protocol skill from Anthropic's anthropics/healthcare repository, a user who exits after Step 4 keeps the saved sections. The skill displays: "✓ Protocol sections saved. You can resume with Step 5 anytime to concatenate." Step 5 is the assembly step. It follows the instructions in `references/05-concatenate-protocol.md` to concatenate all section files into the final protocol document, which is delivered as `waypoints/protocol_complete.md`. After Step 5 completes, the workflow continues to its final summary.